**Q: My retrieval augmented generation bot tends to give longer answers than my reference answers. I assume the LLM judge in Anthropic's Claude Cookbook RAG guide would fail those for not matching?**

Not in the recorded run. In that guide (July 2, 2024), Claude 3.5 Sonnet compared each generated answer with a reference answer and graded on substance. It passed answers that used different wording, such as "Developer Console" versus "Claude Console", and answers that used a numbered list where the reference used a sentence. Extra detail also passed, provided it didn't contradict the reference. Omissions were what it penalized. One answer about getting JSON through tool use was marked incorrect because it left out critical elements of the reference, including setting the `tool_choice` parameter.